**Turning on compaction from Rust**

To enable the beta compaction feature on a Claude API request written in Rust, configure context management on the request and give it a compact edit. With the `anthropic` crate, build the beta `MessageCreateParams`, add the beta header, and call `context_management()` with a `BetaContextManagementConfig`. The edit that config must hold is `BetaCompact20260112Edit::new()`.

```rust
use anthropic::types::beta::messages::{
    BetaCompact20260112Edit, BetaContextManagementConfig, BetaMessageParam, MessageCreateParams,
};

let config = BetaContextManagementConfig::new().add_edit(BetaCompact20260112Edit::new());
let params = MessageCreateParams::new("claude-opus-5-6", [BetaMessageParam::user("Hello")], 16000)
    .add_beta("compact-2026-01-12")
    .context_management(config);
let message = client.beta().messages().create(&params).await?;
```